Claude Opus 3 (`claude-3-opus-20240229`) is retired on Anthropic-operated platforms, including the Claude API, which means that requests to it fail. Anthropic deprecated it on June 30, 2025, telling developers about the upcoming retirement, and retired it on January 5, 2026. Applications that still reference this ID should switch to `claude-opus-4-8`, the recommended replacement.